**Q: How did OpusClip get its ROI calculator made, and did it do anything for sales?**

After weeks of failed internal attempts, Franz-Josef Schrepf, OpusClip's Head of Enterprise Revenue and Partnerships, fed transcripts from internal meetings to Claude Code and asked it to design a return-on-investment (ROI) calculator for live sales calls. Within 60 minutes, Claude Code produced a spreadsheet calculator. Anthropic's case study describes it as detailed enough to build a business case but simple enough for customers to experiment with, and says the sales team uses it daily. In its first month, the calculator unblocked five enterprise deals.